**Sett and Claude: the sequence of events**

Anthropic's case study follows Sett, a Tel Aviv software company with 45 people that builds AI-powered playable ads (interactive mini-games for acquiring mobile game users) for nearly 50 studios, from mid-size publishers to top-grossing enterprise studios. The stages below are in order.

**Stage 1: unmet demand.** Sett's studio customers spend hundreds of thousands to millions of dollars a month on user acquisition across Meta, AppLovin, Unity and Google, and need dozens of playable ads monthly to learn which concepts deserve scaled spend. Agencies and larger internal teams had not supplied enough creative diversity.

**Stage 2: model selection.** Sett ran comparative tests of Claude against other leading models, scoring them with its "Last Mile" metric, the amount of human work remaining after the AI finished its part. According to CTO Yoni Blumenfeld, Claude's output needed the least refinement to reach a finished state.

**Stage 3: implementation.** Sett, listed as a small EMEA software company on the Claude Platform with AWS as partner, built its system with Opus 4.5 as the core model. Teams at Anthropic and Amazon Bedrock helped on operational aspects, including resolving scaling challenges.

**Stage 4: toward autonomy.** At the time of the case study, Sett was building a fully autonomous user acquisition agent that links creative generation to performance data and contextual signals about how players engage with ads. Early versions were in development and some components were in production. The system could already spot a failing part of an ad, such as a puzzle too difficult to complete, and automatically ideate simplifications for the next iteration.